# Lecture notes: four experimental habits in Claude Platform measurements

**Vary one thing.** Anthropic's support-desk prompt-audit evaluation, reported August 8, 2026, started from one clean system prompt and made six variants. Each added a single pattern common in prompts for Claude Opus 4.8 and Claude Sonnet 4.6. The 44 Anthropic-constructed tickets were graded deterministically. Running the older model, the newer model on the same prompt, and the newer model after the audit separates the effect of the model change from the effect of the cleanup.

**Include a control.** On October 20, 2026, Anthropic tested whether a Messages API request with `max_tokens: 0` refreshes a 5-minute prompt cache entry. Sent 4 minutes after a 10,000-token system prompt was written, it produced no output, read the full entry, and wrote nothing. The entry was still readable 8 minutes after the write. The control omitted that request, and the prefix was rewritten 12 times out of 12: three trials each on Claude Fable 5.1, Claude Opus 5.5, Claude Sonnet 5.5, and Claude Haiku 5.5.

**Account for substitutions.** The Claude Sonnet 5.5 cache runs sent a PNG where the Claude Sonnet 5 runs had sent an animated GIF. The comparison holds because the Claude API uses only a GIF's first frame, the PNG showed that frame, and the input token counts matched.

**Report a median and explain the exceptions.** The 1-hour cache broke even with the 5-minute cache at about 3% of turns paused in a 20-issue triage job: about 3.3% on Claude Sonnet 5, 3.1% to 3.2% on Claude Opus 5.5, and about 3.1% on Claude Sonnet 5.5. Each is a median across sessions. At 5% paused, the settings still tied on Claude Sonnet 5, because that draw's pauses fell on small prefixes.